**`showTurnDuration`**

`showTurnDuration` is a setting added in Claude Code 2.1.7 for hiding turn duration messages. An example of such a message is "Cooked for 1m 6s". Another addition in version 2.1.7 concerned permission prompts: users became able to provide feedback when accepting one.